**Human accountability in the AI-native SDLC**

The AI-native software development lifecycle (SDLC) supported by Claude keeps humans accountable for every decision that requires judgment. Claude Academy's AI-native SDLC playbook states this alongside its stage-by-stage shifts, in which AI generates tests and code, agentic review is layered into deployment, and agents monitor live deployments. Those shifts change who does the work, while accountability for judgment stays with people.